Before letting her small web agency automate its commits, Amara asks three questions. Will the messages follow a recognizable convention? What happens to the `.env` file sitting in a project folder? And will the history show that a tool was involved?

The README of Anthropic's Commit Commands Plugin for Claude Code addresses each one in its feature list for `/commit`, the slash command that drafts a message from staged and unstaged changes and then creates the commit. According to the README, `/commit` follows conventional commit practices. It avoids committing files with secrets, and the README names `.env` and `credentials.json` as examples. It also includes Claude Code attribution in the commit message.

The same README still recommends reviewing the staged changes before committing, so Amara's developers keep that check when they run `/commit`.